To find a saved freedom-to-operate triage memo, first check whether it was written under an active matter with matter workspaces enabled. If so, the file is here:

```
~/.claude/plugins/config/claude-for-legal/ip-legal/matters/<matter-slug>/outputs/fto-triage-<subject-slug>-YYYY-MM-DD.md
```

An active matter's `history.md` gains a one-line entry as well. In any other case Claude reports the path, which follows this pattern:

```
~/.claude/plugins/config/claude-for-legal/ip-legal/outputs/fto-triage-<subject-slug>-YYYY-MM-DD.md
```

These locations are set by the `/ip-legal:fto-triage` skill in the ip-legal plugin of Anthropic's claude-for-legal repository.